**Building a cost spreadsheet. What are all the per-token rates for Claude Fable 5, caching and batch included?**

Rates for Claude Fable 5 are quoted per million tokens (MTok):

| Item | Rate |
| :--- | :--- |
| Input | $10 / MTok |
| Output | $50 / MTok |
| 5-minute cache write | $12.50 / MTok |
| 1-hour cache write | $20 / MTok |
| Cache read | $1 / MTok |

Sending work through the Batch API takes 50% off both input and output, which works out to $5 and $25 per MTok. With prompt caching, writing to the cache costs more than ordinary input, and the 1-hour write costs more than the 5-minute one, while reading costs a tenth of the input rate. That cache read ratio varies among Claude models, so don't copy it into rows for other models without checking.